An incident playbook can go stale without a single edit, because the system it describes has moved on. A migration, a tool swap or a new architecture can all cause this. Anthropic's On-Call Kit says teams tend to forget to re-grade their playbooks at that point, and it asks them to do so using incidents that happened after the infrastructure change. The instruction is part of the kit's replay evaluation in `eval/replay.md`.